At an e-commerce company, the gateway team serves Claude models under house names such as `fast-coder` and `deep-review`. Aiko, a backend developer, has set `CLAUDE_CODE_ENABLE_GATEWAY_MODEL_DISCOVERY=1`, and the gateway's `/v1/models` response includes both names, but neither turns up in Claude Code's `/model` picker.

Gateway model discovery, which reads that endpoint at startup on Anthropic Messages gateways, applies a filter to each `id`. It keeps only those containing `claude` or `anthropic`, matched case-insensitively, and ignores the others. The house names have neither word, so discovery passes over them even though Claude models sit behind them.

Aiko doesn't have to wait for the gateway team to rename anything. Developers can add aliases that miss the filter by hand, using Claude Code's model configuration variables.